**Is opening the repository too early to ask, and is editing too late?**

For a coding agent on the Claude API, finding files or fetching a source should happen first, because these steps are orientation rather than substantive work. Editing code, writing output or declaring an answer should wait until a stronger model has been consulted, as should settling on an interpretation or building on an assumption. This sequence is the main rule of the timing block Anthropic suggests for executor models that use the beta advisor tool (`advisor_20260301`).